A music streaming service's comparison code expects an event object on one side and a result on the other. For one control it has only a stand-in record, and the function crashes on the empty event.

The daily Security posture check, run against Claude Platform's Compliance API, says how to treat that record. A row 10 placeholder covers an attestation that the endpoint shows when no stored Activity Feed activity matches it. Build it from the response entry and mark it as having no activity. In the decision table, read it as an `attested` activity at that `attested_at`, with the value that pairs with its `status`, if any. While an attestation is in effect, `attested_completed` pairs with `completed`, and both `attested_accepted_risk` and `failed_check_accepted_risk` pair with `accepted_risk`. Nothing pairs with `control_failed`. The function can then handle the placeholder like any other activity.